**Questions and answers: getting only part of the Security posture results**

These answers concern the Compliance API endpoint `GET /v1/compliance/organizations/{organization_id}/security_posture`, which reports on an organization's security controls.

*Can I request only the single sign-on control?*
No. The endpoint has no subresource for an individual control, and none for a summary. Fetch the whole response, which covers one organization and arrives unpaginated, and select the entry yourself.

*Can I filter on the server with a query string?*
No. The endpoint takes no query parameters, and sending one returns 400. The same status comes back when the required `anthropic-version` header is missing.

*What should a local filter match on?*
Match on `id`. A control's `id` is identical across organizations and does not change over time. The `display_name`, such as "Single sign-on (SSO)", is English display text that may be reworded, and the same holds for `current_value` and `desired_state`.

```bash
jq '.controls[] | select(.id == "sso_enabled")' posture.json
```

*How do I keep only the Claude Code controls?*
Use `section`. Its 10 values are `identity_access`, `data_privacy`, `capabilities`, `connectors_integrations`, `chats_desktop_mdm`, `cowork_admin_console`, `cowork_desktop_mdm`, `claude_code_admin_console`, `claude_code_managed_settings`, and `healthy_adoption`.

```bash
jq '.controls[] | select(.section == "claude_code_admin_console"
  or .section == "claude_code_managed_settings")' posture.json
```

*Is that list of sections final?*
It can grow. When your code meets a `section` value that it does not recognize, it should handle the value as a separate section instead of rejecting the response or folding the control into an existing group.